**With Claude Managed Agents, do I still have to walk through `tool_use` blocks and send `tool_result` messages for everything?**

No. That cycle belongs to a Messages API agent loop, where your code iterates over the `tool_use` content blocks in each response, executes every tool, and loops back with `tool_result` messages. Claude Managed Agents (beta) splits tools into two groups. Built-in tools execute automatically inside the session sandbox, with no dispatch code from you. Custom tools, the ones you declare yourself, are the only kind your client handles, and the session signals them with `agent.custom_tool_use` events. When migrating, keep the implementations of your custom tools and trigger them from those events.